`stream=True` is the argument that makes `client.messages.create(...)` in the Anthropic Python SDK stream its response using Server-Sent Events (SSE). The call returns an iterable of events, each with a `type`. `AsyncAnthropic`, the async client, has the same interface: await the call, then loop with `async for event in stream`.

```python
from anthropic import Anthropic

client = Anthropic()

stream = client.messages.create(
    max_tokens=1024,
    messages=[{"role": "user", "content": "Hello, Claude"}],
    model="claude-opus-5-6",
    stream=True,
)
for event in stream:
    print(event.type)
```